# Troubleshooting: A Memory-Backed Session Sits Idle on a Mac

**Symptom.** A Claude Managed Agents (beta) session on a self-hosted environment has a memory store attached. The worker, the process on your host that claims sessions and mounts their stores, runs on macOS. The session stays idle, and no error event arrives.

**Likely cause.** The worker has to create a directory for each store under `/mnt/memory`. macOS keeps its root volume read-only, so `mkdir` cannot create `/mnt`. When the worker is unable to make the store's directory it fails the work item, which leaves the session idle and silent.

**Diagnosis.** List the two paths:

```bash
ls -ld /mnt /mnt/memory
```

On a prepared Mac the first line ends with `/mnt -> System/Volumes/Data/mnt`, and the second shows that the worker's user owns `/mnt/memory`.

**Fix.** With administrator rights, put the directory on the writable data volume and have macOS link `/mnt` to it. Start by running `cat -et /etc/synthetic.conf`. Skip the `printf` command below if the line `mnt^ISystem/Volumes/Data/mnt$` is there, and stop if a different line begins with `mnt`, since something else defines `/mnt`. When the final line lacks a closing `$`, run `echo | sudo tee -a /etc/synthetic.conf` before appending.

```bash
sudo mkdir -p /System/Volumes/Data/mnt/memory && sudo chown "$USER" /System/Volumes/Data/mnt/memory
printf 'mnt\tSystem/Volumes/Data/mnt\n' | sudo tee -a /etc/synthetic.conf
sudo /System/Library/Filesystems/apfs.fs/Contents/Resources/apfs.util -t
```

Replace `"$USER"` if the worker runs under another account, and run `printf` a single time. The last command builds the link with no restart.

**If the link is already correct.** Look for anything at the store's `mount_path`, such as `/mnt/memory/user-preferences`. The worker also fails the work item when that path exists beforehand, even as an empty directory.